**An assertion that crashes the progress service**

A polling firm has an agent code open-ended survey answers in stages. Its progress service keeps one `current_stage` variable and raises an exception if a stage begins out of turn or isn't in the plan.

That's too strict for Claude Managed Agents (beta). A workflow run (one execution of a multi-agent program the agent wrote) declares its stages in the `phases` list of `workflow_run.created`. Phases run one at a time, in that order, each at most once, but the API doesn't guarantee it. A client should handle:

- more than one open phase
- a phase that isn't in `phases`
- a listed phase that never starts, even in a run that completes

Keep a set of open phases instead of one variable. Every phase that starts also ends, before the run's `workflow_run.status_ended`, so the set is empty by then.